The Anthropic account representative is the contact for two Claude API data retention questions. The representative can confirm whether an organization has legacy zero data retention (Legacy ZDR) arrangements in place, which the organization's contract terms also show. The representative is also the person with whom to discuss deletion options for data from features that are not ZDR eligible.